An empty string in `outcome_evaluation_start_id` on a `span.outcome_evaluation_end` event has a specific cause in Claude Managed Agents (beta): the session was interrupted while an outcome (a rubric-graded target result) was active, before any evaluation start event had fired. The `result` on that event reads `interrupted`, as it does for any interruption of an active outcome. To halt the current outcome this way and make room for a different one, a developer sends the session a `user.interrupt` event.